Besides supplying knowledge base entries to Claude, a prompt can say explicitly that they are the first place to look. Anthropic's IT support prompt does both: it lists the entries inside a `<kb>` tag and then points Claude to them as the basis for its answers. The wording it uses for this step of retrieval grounding is "When helping users, always check the knowledge base first."